**Q: If I launch ten agents in Claude Code's agent view, do they count against my subscription limits? I was hoping background work was metered separately.**

They count, and rate limits apply. A background session consumes your subscription usage in the same way an interactive session does. Running ten agents in parallel therefore uses up quota roughly ten times as fast as running a single one.

This is one of the stated limitations of agent view, the screen opened with `claude agents` for dispatching and monitoring background sessions, which is in research preview. A bug fix, a pull request review, and a flaky-test investigation dispatched as three rows all draw on your usage while they run.